**Q: What happens after a workflow run ends in Claude Managed Agents? Who looks at the results?**

The agent that your session runs does. In Claude Managed Agents (beta), that agent writes a workflow, a program that runs many agents and combines their results, and the server executes it in the background. Once the run ends, the session's agent is given a turn in which it reads what the run did. From there it can reply to you, or it can start a further run.

Two things follow for your client. The end of one run doesn't always mean that the task is over, since another run may start. The follow-up turn isn't guaranteed to be immediate either: in certain cases it arrives later, and in some it doesn't arrive at all.